**Q: Odd one: Claude Haiku 4.5 has thinking enabled, no error comes back, yet there's no thinking block. My messages end with a partial assistant turn. Related?**

Yes. Ending the conversation with an `assistant` message is called prefill, and on models that still accept it, such as Claude Haiku 4.5 and Claude Opus 4.5, the Claude API serves a prefilled request with thinking turned off. Remove that final `assistant` message to get thinking back.

Upgrading won't let you combine the two. Claude 4.6 and later models, along with Claude Mythos Preview, reject prefill altogether, so the same request would be refused there instead of being served without thinking.